The meeting password key is spelled differently in the two views of the Zoom Meeting SDK for Web: the embeddable Component View writes `password`, and the full-page Client View writes `passWord`. In the Zoom plugin's web reference in Anthropic's knowledge-work-plugins repository, the capital-W form appears next to `meetingNumber`, `userName`, `userEmail`, a `signature` obtained from the auth endpoint, and `success` and `error` callbacks. Together these make up the argument to `ZoomMtg.join()`.

```javascript
ZoomMtg.join({
  meetingNumber: '123456789',
  userName: 'User Name',
  signature: signature,
  userEmail: 'user@example.com',
  passWord: 'meeting-password',
  success: (res) => console.log('Joined meeting'),
  error: (err) => console.error('Join error:', err)
});
```